**A small fix without rewriting the file**

Renaming a variable on one line or correcting one condition calls for an edit that touches only a specific string. Claude can express this through the Claude Messages API text editor tool (`str_replace_based_edit_tool`) by quoting the current text in `old_str`, the desired text in `new_str` and the file location in `path`. A near match is not enough, since the quoted text has to agree with the file down to its whitespace and indentation. The command that does this swap is `str_replace`.